The Claude Code communications kit in the Claude Help Center supplies draft copy, not finished copy. Before any message goes out, an organization is expected to make three edits: rewrite the text in its own voice, swap the example tasks for real bugs and modules from its own codebase, and fill in every [bracketed placeholder], such as [Owner name] or [module]. This applies to everything in the kit, including the launch announcement and the twenty drip-campaign posts.